What exactly should go back to Claude when a harvest record will not parse? A developer at a farming cooperative has caught the failure in Python but has no reply to send.

With fine-grained tool streaming on the Claude API (`eager_input_streaming` set to `true`), tool input streams unvalidated and may be broken JSON. The reply is a tool result block with four fields: `type`, the failed call's `tool_use_id`, `is_error`, and a `content` string that holds a serialized `INVALID_JSON` wrapper.

```python
import json

# raw_input is the accumulated string that failed to parse
result = {
    "type": "tool_result",
    "tool_use_id": "toolu_01A09q90qw90lq917835lq9",
    "is_error": True,
    "content": json.dumps({"INVALID_JSON": raw_input}),
}
```

Letting a JSON library produce the wrapper matters, because it escapes quotes and other special characters in the bad input correctly; string concatenation is the approach to avoid. A strict tool call whose block stays open gets no such result and is omitted from the next request.